Global context management and autonomous backlog development systems built entirely on Claude models, Claude Tag instrumented in several workstreams across departments, Claude Code as the engineers' primary development tooling, and Claude Enterprise rolled out across the whole company: these were the examples behind the statement "Caylent runs on Claude." The speaker was Randall Hunt, Chief Technology Officer of Caylent, an AWS cloud consultancy. By his account, customers get those same patterns through two channels, Caylent Accelerate and Caylent's Anthropic consulting division, ACE.